**A helper that restarts for every remark**

Odile runs a small landscape design studio. Her nephew built her a planning assistant on the Claude Agent SDK, and it launches a new call for every sentence she types. She wants to keep talking to one running agent, show it a photo of a sloping garden, and cut it off when it heads down the wrong path.

The Agent SDK feature for all three wishes is streaming input. It keeps a session open, so the application can send that session more than one message while it runs. It also lets the application attach images to a message and stop a response partway through to redirect Claude.

In TypeScript, her nephew passes an async generator of messages as the `prompt` of `query()`. In Python, he opens a `ClaudeSDKClient` and passes each message to `client.query()`.